**A teammate keeps saying we should run Claude Code in a "dev container." I'm new to this. What is it, and do we have to use one that someone else built?**

A dev container is a Docker container that VS Code or a compatible editor manages for you. Your project is mounted into it and Claude Code runs inside, so the isolation covers the full development environment.

You don't need anyone else's definition. Add a `.devcontainer/` directory to your repository and define the container there. Expect to need Docker and a medium amount of setup. Because the project is mounted in, a Claude Code session that can write to the project directory can still change the code in it.